`stream.Enumerate()` yields the events of a Claude Managed Agents (beta) session stream in the C# SDK, and `await foreach` reads them. Each item exposes `Value`, the concrete event object to switch on. It also exposes `EvaluatedPermission`, the permission decided for a tool call, whose `Raw()` string is "allow", "ask" or "deny".

```csharp
using var stream = await client.Beta.Sessions.Events.WithRawResponse.StreamStreaming(session.ID);
await foreach (var e in stream.Enumerate())
{
    string? permission = e.EvaluatedPermission?.Raw();
    switch (e.Value)
    {
        case BetaManagedAgentsAgentToolUseEvent call when permission == "ask":
            // confirm or deny the call
            break;
    }
}
```